Suppose a Claude Platform organization in the Enterprise Frontier Safeguards (EFS) beta can't delete an Amazon S3 storage destination, because Anthropic's records don't show that it uses Claude for internal tools alone. Removing the bucket's IAM roles right away would be premature. Before it takes away Anthropic's access to the bucket, the organization should talk to its Anthropic account team.